**The session budget and workflow runs**

A session's budget in Claude Managed Agents (beta) affects whether its workflow runs keep working. A workflow run is the execution of a program that the agent wrote to run many agents. When the session reaches its budget, a running run pauses and becomes idle. Raising the budget makes the run running again, and so does removing the budget. The exception is a run that an interrupt paused too: changing the budget does not restart that one.